A research software developer is writing a script that picks the right schema file for each instrument in a cell culture lab: a cell counter, a UV-Vis instrument and a microplate reader. He wants to predict each file's path instead of clicking through folders.

In the official repository of the Allotrope Simple Model (ASM), the JSON-based standard for lab instrument data, paths under `json-schemas/adm/` follow one layout: a folder named for the technique, then `REC/<year>/<month>/`, then `<technique>.schema.json`. The ASM schema overview in the instrument-data-to-allotrope skill of Anthropic's bio-research plugin shows it this way:

```
json-schemas/adm/
├── cell-counting/
│   └── REC/2024/09/
│       └── cell-counting.schema.json
├── spectrophotometry/
│   └── REC/2024/06/
│       └── spectrophotometry.schema.json
├── plate-reader/
│   └── REC/2024/06/
│       └── plate-reader.schema.json
└── ...
```

The date folders differ by technique: cell counting sits under `2024/09`, while spectrophotometry and plate reader sit under `2024/06`, so his script cannot assume a single date.